**Q: Which industries have ready-made starter companies in the S&P Global funding-digest skill?**

The skill, part of the S&P Global plugin in anthropics/financial-services, groups its seed (starter) companies under five sectors in its Sector Seed Companies Reference, each with sub-sectors:

- **Technology / Software:** AI / Machine Learning, Cybersecurity, Cloud Infrastructure / DevTools, Fintech and Vertical SaaS.
- **Healthcare / Life Sciences:** Biotech / Pharma, Digital Health and Medical Devices.
- **Energy / Climate:** Climate Tech and Clean Energy.
- **Consumer:** E-Commerce / Marketplace and Consumer Social / Media.
- **Industrials / Logistics:** Logistics / Supply Chain, Robotics / Automation and Space / Aerospace.

Those lists come into play when a user names a sector without naming companies.